When a forecasting job depends on data held in several tools, Claude does more if it can reach those systems itself. You decide what it may access and which permissions apply. The setup is done tool by tool: for every system that Claude should use while running base, upside and downside scenarios, add a separate connector.